Full-ledger access in Anthropic's Small Business plugin comes, according to its connector map, from QuickBooks (which has documented report traps) and NetSuite (through reports and SuiteQL). Another ledger offers no P&L, cash flow or aging report endpoints, journals, bank-transaction feed or bill object, and skills openly request an export for these. It does supply invoices, estimates, sales orders, purchase orders, expenses, customer payments, bank and cash account balances, the organisation record and contacts carrying a 1099 flag. That connector is Zoho Books.